**The two sides of gateway mode on Kubernetes**

Self-hosted Claude Managed Agents is deployed on Kubernetes with two Helm values files, and the egress gateway (`cma-egress`, the proxy for sandbox internet traffic) is enabled in each: first for the server, then for the sandboxes.

A cleanup precedes both when the environment has already run sessions, because existing sandboxes would be unable to start their workers after the switch. Scale `cma-dispatcher` to 0 replicas, delete all `sandboxwarmpools` and `sandboxclaims` in namespace `cma`, and on Google Kubernetes Engine delete all `sandboxes` too. The cleanup is complete when `kubectl -n cma get sandboxes,pods,pvc` returns nothing. Every session, finished or not, permanently loses its `/workspace` files, so needed files are copied first.

On the server side, `cma-server-values.yaml` gains `egressGateway.enabled: true`, a host list in `server.config.egress.allowed_hostnames`, and `egressGateway.proxyAddress`. That address combines a free IPv4 address from the cluster's Service range with port 3128. Apply it:

```bash
helm upgrade cma-server kubernetes/server/chart --namespace cma-server -f cma-server-values.yaml --wait
```

On the sandbox side, `kubectl -n cma-server get svc` reveals the server's two Services, whose names in a fresh install appear below. Edit `cma-values.yaml`, leaving its other `egress` values in place:

```yaml
egress:
  mode: gateway
  gateway:
    serviceIP: 34.118.224.53
    serverService: cma-server
    serverEgressService: cma-server-egress
    apiServerCIDRs:
      - 203.0.113.10/32
```

Here `serviceIP` repeats the address chosen for the server side, and `apiServerCIDRs` holds the cluster's API endpoint. Then upgrade the second chart:

```bash
helm upgrade cma kubernetes/chart --namespace cma -f cma-values.yaml --wait
```

This upgrade is what starts the dispatcher again after the cleanup.